**Where `https://ai.mongodb.com/v1` goes in TypeScript**

The value `https://ai.mongodb.com/v1` is what a TypeScript developer supplies so that a key issued by MongoDB Atlas can be used to request Voyage AI embeddings (numerical representations of text). It applies when you work through Voyage AI's official TypeScript client and your credential is an Atlas model API key. Keep in mind that a key with a geographic scope belongs with the endpoint of its own geography. The client option that receives this URL is named `environment`.